**Malformed records in `modernize-verify`**

A malformed record, in the Code Modernization plugin's `modernize-verify` command, has a field that breaks the input's own format: blanks or letters in a numeric field, a stray tab, a wrong length, a blank line. Such records have no end, and the old system tolerates each in its own odd way. Claude tries them only when `analysis/$system/INTENT.md` ("What must stay true") says behavior must match exactly, quirks included, or when no `INTENT.md` exists. Otherwise it keeps to valid records and adds one line to `leftOut` in `test-runs.json` saying that malformed records were not tried and why.